**Fields of an `s3_mount` resource (Claude Managed Agents on Amazon Bedrock, beta)**

An `s3_mount` entry in the `resources` array of `POST /anthropic/v1/sessions` mounts an S3 folder into the session's sandbox. It takes `type: "s3_mount"`, `mount_as`, `mount_path`, `region` and `s3_uri`. `region` is the AWS Region of the bucket, such as `us-east-1`. The fields `description`, `instructions` and `is_output` are optional. `mount_as` accepts `"read_write"` or `"read_only"` and is required, so no folder starts writable unless you ask for it.

```json
{
  "type": "s3_mount",
  "mount_as": "read_only",
  "mount_path": "/mnt/reference",
  "region": "us-east-1",
  "s3_uri": "s3://my-bucket/reference/"
}
```